Lifesight's connector for Claude authenticates with OAuth. After the connection is made, access follows the workspace membership and permissions of the user's Lifesight account, so the account determines what can be reached from Claude. The connection is also reversible: the user can revoke it in Lifesight, the marketing measurement platform to which the connector links Claude.